**Interleaved thinking in the Claude API**

Interleaved thinking changes where thinking blocks, the content blocks that hold reasoning, appear in a tool loop. It doesn't determine whether tool calls can be chained: Claude models that support thinking with tool use, such as Claude Opus 5.5, chain calls with or without it. The feature covers client tools and server tools alike. With server tools, a single response can hold thinking blocks between its calls.